**Q: How does my Windows app find out that a translation failed during Zoom live transcription?**

Override `onLiveTranscriptionMsgError` in the caption event listener. It is a callback of `IClosedCaptionControllerEvent` in the Zoom Meeting SDK for Windows, and it is called when a translation error occurs. The Windows captions guide in the Zoom plugin, a partner-built Claude plugin in Anthropic's knowledge-work-plugins repository, gives this declaration:

```cpp
virtual void onLiveTranscriptionMsgError(
    ZOOMSDK::ILiveTranscriptionLanguage* spokenLanguage,
    ZOOMSDK::ILiveTranscriptionLanguage* transcriptLanguage
) override;
```

The callback receives two arguments, and both are pointers to `ILiveTranscriptionLanguage`. The first is named `spokenLanguage` and the second `transcriptLanguage`. Those two language objects are the only parameters in the signature, so the declaration includes no error code or message string.